Before a client demo, Yusuf, a freelance developer, asked Claude Code to record his checkout page in Chrome and got back "Browser extension is not connected". With ten minutes left, he needed a short sequence instead of guesswork.

For this error in Claude Code's Chrome integration, the steps run in this order:

1. Check that the Claude in Chrome extension is signed in to the same claude.ai account and organization as Claude Code. The `Organization` row of `/status` shows Claude Code's organization.
2. Restart both Chrome and Claude Code.
3. Run `/chrome` at the Claude Code prompt to reconnect.

If the error persists and the organization Yusuf is signed in to uses IP allowlisting, the allowlist may be rejecting the connection to `bridge.claudeusercontent.com`, which points to a network setting rather than the extension.